The filter `.content[] | select(.type == "text") | .text`, run with `jq`, outputs the text of every text block in a Claude Messages API response. It has three stages: iterate over the `content` array, let through only the blocks whose `type` equals `"text"`, and read the `text` field of each one. Blocks of any other type are skipped. Applied to a reply stored in a shell variable, the command is:

```bash
echo "$response" | jq -r '.content[] | select(.type == "text") | .text'
```